Startup code that logs the model's reply will find nothing to log after a cache warm-up call on the Claude API. The `content` field is `[]`, the `stop_reason` field holds `"max_tokens"`, and only `usage` has substance, including the normal cache-write charge under `cache_creation_input_tokens`. None of this signals a failure. The API processed the prompt, wrote the prompt cache at the `cache_control` breakpoint and returned right away. That combination of fields is the expected result of a pre-warm request sent with `max_tokens: 0`.